**Q: We have a few hundred stale plugins to purge from a manual marketplace, while another job updates plugins. Deletes have their own quota, right?**

They don't. The Delete Plugin endpoint (`DELETE /v1/organizations/plugins/{plugin_id}`) in the Plugins API for Claude Enterprise is limited to 60 requests per minute per organization, and that allowance is shared by all Plugins API requests that create, change, or delete something.

Because the limit is counted for the whole organization, your purge and your update job draw on the same 60 requests. If the update job makes 20 changes in a given minute, 40 requests remain for deletes in that minute. Pace the two jobs together so that their combined create, change, and delete calls stay within the limit.